**Revise until the reviewer is satisfied, within limits**

An e-learning company generates lesson scripts. Its developer wrote a loop by hand: send a draft to a reviewer agent, read the verdict, send it back to the writer, and stop after a few tries. He maintains that loop for every new course format.

A workflow in Claude Managed Agents (beta) can carry this logic. A workflow is a program that the session's agent writes to run other agents, and it can divide its work into named stages called phases. Inside a phase, the program can repeat work and choose its next step from what an agent returned. It can, for example, have a draft revised until a review passes or a set number of rounds is used up. With `workflows` turned on in the agent's `multiagent` block, he describes the review standard and the number of rounds.